An analyst at a real estate firm wants Claude to answer questions about Maryland properties, but she has no account with the state and no key to paste in. A colleague traveling abroad wants to do the same. Maryland Community Compass, the State of Maryland's free neighborhood development platform, reaches Claude through its MCP server, the connection that supplies Claude with the platform's tools. The server exposes more than 20 of them, and they let Claude answer questions about any Maryland address, parcel, or geography. All are read-only, so they retrieve information without changing it. The analyst needs no credentials, because the server requires no authentication. One condition applies to her colleague: requests must come from a US-based network, so a connection from outside the United States does not meet the requirement.